**I'm new to the claude-for-manufacturing plugin. Is there a filled-in nonconformance report I can look at to see the format?**

Yes. The NCR (nonconformance report) contract, `shared/contracts/ncr.md` in the claude-for-manufacturing plugin of the GitHub repository anthropics/claude-plugins-official, contains an abbreviated sample NCR written in YAML at contract version 4. That contract defines the record that the `ncr-writeup` skill hands to the `root-cause-capa` skill. The sample shows one measurement, containment entries for all five locations where suspect parts can be, and a recurrence of an earlier problem. It opens like this:

```yaml
contract_version: 4
ncr_ref: NCR-2026-0418
site: Fairview
part_number: PN-4471-B
```

The site, the people, the customer ("Example Aerospace") and the part numbers are made-up sample data that only illustrate the shape of the record.